**Code review flagged our use of Claude Opus 4.7 as "old". Is the reviewer right, and do we have to rip it out today?**

The reviewer has a point, but nothing is broken. Claude Opus 4.7 is a legacy model: it remains available, and your requests to it can keep running. It is no longer the current member of the Opus line, though. That position belongs to Claude Opus 5.6, and Anthropic's advice to anyone on Claude Opus 4.7 is to consider migrating to it.

A reasonable response to the review is to open a migration ticket rather than an emergency fix. Anthropic publishes a migration guide for Claude Opus 5.6 that describes what changes when you move from Claude Opus 4.7, which gives you a starting checklist for the work.